# How to draft process correspondence with `/process-letter`

The Investment Banking plugin in Anthropic's GitHub repository anthropics/financial-services includes a command, `/process-letter`, for drafting a process letter or bid instructions. The plugin's README lists process letters among its deal materials, next to CIMs (Confidential Information Memorandums), teasers and buyer lists.

**Step 1: Load the plugin.** Point Claude at the plugin's folder:

```bash
claude --plugin-dir /path/to/investment-banking
```

Copying the plugin to a project's `.claude-plugin/` directory is the other installation route that the README gives.

**Step 2: Decide whether to name a letter type.** The command's argument hint reads "[IOI or final bid]", where IOI stands for indication of interest. Its instructions recognize three types: IOI, final bid and management meeting invite. The third is accepted even though the hint does not show it.

**Step 3: Run the command.** To request correspondence for the final bid, type:

```
/process-letter final bid
```

Because a type is specified here, the command directs Claude to use it. You can also run the command with nothing after it:

```
/process-letter
```

With no letter type given, Claude is instructed to ask you what stage the process is in, so be ready to answer that question.

**Step 4: Know where the drafting comes from.** In either case, `/process-letter` tells Claude to load the skill named `process-letter` and draft the process correspondence. The README describes that skill as covering "Bid instructions and process correspondence", the same words that it uses for the command.